Jonas pasted a short path, `target\release\weather`, into Claude for Desktop's settings file on his Windows PC, and the weather tool he compiled in Rust does not appear.

Three details need fixing. For a compiled Model Context Protocol (MCP) server, the `command` value in `claude_desktop_config.json` must be the absolute path to the binary. Running `cd` in Windows Command Prompt from the project directory prints that directory's full path, and `pwd` does the same on macOS or Linux. On Windows, the path in the JSON must also use double backslashes (`\\`) or forward slashes (`/`), and it must include the `.exe` extension:

```json
{
  "mcpServers": {
    "weather": {
      "command": "C:\\ABSOLUTE\\PATH\\TO\\PARENT\\FOLDER\\weather\\target\\release\\weather.exe"
    }
  }
}
```

Jonas replaces the placeholder folders with the output of `cd`, doubles each backslash, saves the file, and restarts Claude for Desktop.